**Q: I have two `Stop` hooks in a Claude Agent SDK app. If one times out, is the other one's decision thrown away too?**

Not on Claude Code v2.1.273 or later. A `Stop` or `SubagentStop` callback that exceeds its timeout counts as returning no decision. The agent, or the subagent in the case of `SubagentStop`, stops as if that callback had allowed it, and a decision from your other hooks on the same event still applies. Your second hook's decision therefore stands. Earlier versions did what you describe: before v2.1.273, a timed-out `Stop` or `SubagentStop` callback counted as a failed hook run, and Claude Code discarded the decisions of your other hooks on the event.